**Q: Claude already knows plenty about Kyoto and Lisbon. Why bother with Web Search for trip planning?**

Travel information changes constantly: prices fluctuate, attractions update their hours, and conditions vary. With Web Search enabled in the Claude app, Claude researches current information from multiple sources instead of relying on older training data. The difference matters especially for four things: costs, seasonal weather, recent reviews and travel advisories. A budget comparison or a safety check on a destination depends on exactly those details. Toggle Web Search on in the chat bar before starting. In the new Claude experience there's no toggle, and Claude searches the web when it helps.